Luis has his own PreToolUse hook in Claude Code and a personal skill for code review. His team wants him to install a shared bundle that contains a PreToolUse hook too, plus a skill with the same name as his. He backs up his files, expecting them to be replaced.

They won't be. The bundle is a Claude Code plugin, and a plugin doesn't overwrite the user's configuration. Its components run alongside Luis's own, in two different ways. Hooks stack: the plugin's PreToolUse hook and his PreToolUse hook both fire on every tool call, and neither replaces the other. That is why he should read the plugin's details before installing. Skills, agents and commands are namespaced under the plugin name, and a plugin's skill runs as `/plugin-name:skill-name`, so the two review skills never clash.